Tomasz is building a Python client for a Model Context Protocol (MCP) server that a colleague maintains. The server offers ready-made message templates, and Tomasz has hard-coded their names in his menu. Whenever his colleague adds a new one, the menu goes out of date.

Those templates are MCP prompts, which are sets of user and assistant messages defined on the server for a client to use. The client can ask the server for all of them. Tomasz adds a `list_prompts` method to his client class, where `self.session()` returns the client's session with the server:

```python
async def list_prompts(self) -> list[types.Prompt]:
    result = await self.session().list_prompts()
    return result.prompts
```

The method awaits the session's own `list_prompts` call and returns the `prompts` array from the result. Tomasz can build his menu from that list of `types.Prompt` objects instead of from names typed by hand.